An engineering manager was weighing whether to give translators a written set of porting rules or let them work freely, and she wanted evidence from a real trial. Anthropic's code-migration-kit-with-claude-code repository keeps one in `examples/run1-toml`: a difference report preserved from the kit's first dogfood run.

That report compared two TypeScript translations of `encoder.py` from toml 0.10.2. Translation A followed the migration rulebook, and Translation B was a scratch baseline written independently. After formatting and naming differences were excluded, 14 material differences remained. The tally was rulebook right 9, native right 2, both defensible 2 and both wrong 1. "Rulebook right" meant A's rulebook-derived answer won, and "native right" meant B's independent answer won. Behavioral claims were checked by running the Python original and a faithful extraction of A's string logic.